Some applications send a person off to a meeting in the Zoom client or the Zoom web client and have no need for embedded UI of their own. For that case, the meeting-links guide in the partner-built Zoom plugin for Claude recommends a meeting link over the Zoom Meeting SDK, which it reserves for embedding and SDK-level control. The REST API's name for that meeting link is `join_url`.